**`ANTHROPIC_DEFAULT_MODEL` compared with `ANTHROPIC_MODEL`**

These two Claude Code environment variables treat a saved `/model` choice in opposite ways. `ANTHROPIC_DEFAULT_MODEL` (v2.1.236 or later) gives way: a model you save with `/model` takes precedence over it, including on later launches. `ANTHROPIC_MODEL` does not give way: while it is set, Claude Code returns to that variable's model on the next launch, whatever you saved with `/model`.